No execution loop is needed in your application for the commands Claude runs in its sandbox: they run server-side, and their results reach Claude before the request ends. This is how the code execution tool in the Claude API works, so you neither run the code nor return a `tool_result` for it. Expect a delayed result in one case, when Claude also calls one of your client tools. The code execution call then comes back with no result until you have returned `tool_result` blocks for those client tools, and a later response delivers it.